**What's the default lifetime if I upload to Claude and pass no expiry at all? 30 days? 90?**

Neither. A file uploaded to the Claude Files API without `expires_in_seconds`, the optional upload parameter that sets an expiry, has no expiry and persists until it is deleted. The 90-day figure is only the longest value that you can choose for that parameter.

In Python, using `client.files` with no beta header (SDK 0.124.0 or later), such a file reports `None` for `expires_at`:

```python
from pathlib import Path

kept = client.files.upload(file=Path("style-guide.pdf"))
print(kept.expires_at)  # None

client.files.delete(kept.id)  # removes it when you're done
```

Requests that still send the older `files-api-2025-04-14` header differ: they get `expires_at` back only when an expiry is set.